An `ephemeral` cache entry, the only type that Claude prompt caching supports, becomes available only after the first response starts. Parallel requests get cache hits if the application waits for the first response before sending the rest. The entry then lives for 5 minutes unless the 1-hour duration is set. In a Python Messages API call, automatic caching requests this type with a top-level argument:

```python
cache_control={"type": "ephemeral"}
```